**Setting up Claude Tag**

Claude Tag, the beta on Team and Enterprise plans that lets teams work with Claude inside Slack, is set up by a Primary Owner or an Owner. Setup has two parts. The Primary Owner or Owner grants Claude access to selected Slack channels, and connects Claude to the tools, data, and codebases of their choosing. Members can then tag @Claude in those channels.